**A dialogue: inspecting a plugin's MCP server in Claude Code**

*Junior:* I installed `my-plugin`, which bundles a stdio MCP server. `claude mcp get` shows only `Command: stdio` and `DB_URL=[REDACTED]`. Is something broken?

*Senior:* No, the hiding is deliberate. Values configured for a plugin's stdio or WebSocket server can carry credentials, so that command masks them. Each environment variable prints as `NAME=[REDACTED]`. With a WebSocket server you would get `URL: ws` and `<name>: [REDACTED]` per header, and `claude mcp list` would put `ws` where the URL normally goes.

*Junior:* Then how do I learn what it runs?

*Senior:* Locate the plugin on disk and open its `.mcp.json` or `plugin.json`.

*Junior:* The `.mcp.json` at the plugin root has this:

```json
{"mcpServers": {"database-tools": {"command": "${CLAUDE_PLUGIN_ROOT}/servers/db-server", "args": ["--config", "${CLAUDE_PLUGIN_ROOT}/config.json"], "env": {"DB_URL": "${DB_URL}"}}}}
```

*Senior:* That is a typical bundled stdio server: a command, its arguments and an environment, with `${CLAUDE_PLUGIN_ROOT}` standing for the plugin's installation directory.

*Junior:* The key is `database-tools`, so I can use that in a permission rule for its `query` tool?

*Senior:* The key alone is not enough. Permission rules, a skill's `allowed-tools`, a subagent's `tools` field and hook matchers take the full form `mcp__plugin_<plugin-name>_<server-name>__<tool-name>`, which here is `mcp__plugin_my-plugin_database-tools__query`. A hook matcher like `mcp__database-tools__.*` would never fire.

*Junior:* What goes in the `server` field of an `mcp_tool` hook?

*Senior:* That field expects a configured server name, so use the scoped one, `plugin:my-plugin:database-tools`. The general pattern is `plugin:<plugin-name>:<server-name>`.